A product designer learning to code understands short snippets but gets lost when she tries to picture a whole project. She wants to look through a complete example before starting her own shared tool for Zoom meetings, and asks a colleague where to find one.

The colleague opens the Collaborative Apps guide in the Zoom plugin, a partner-built Claude plugin in Anthropic's knowledge-work-plugins repository. The guide covers collaborative Zoom Apps, which let multiple meeting participants interact with the same shared state simultaneously. Under its detailed guides it points to one sample app, at https://github.com/zoom/zoomapps-texteditor-vuejs. The same list names three further guides: Collaborate Mode Example for a complete implementation, App Communication for instance messaging, and Breakout Rooms for cross-room state sync. The designer starts with the sample app's address and reads from there.